Priya runs desktop IT for a logistics firm on a third-party deployment of Claude Desktop. Dispatchers keep asking whether a job belongs in Chat or in Cowork, and she would rather give them one place to work.

Claude Desktop v2.31226.0 (2026-10-08) added the configuration key `desktopHome` for third-party deployments. It controls Unified Claude (beta), which combines Chat and Cowork into one experience with Cowork's agentic capabilities. The key had three states:

- `standard` turned Unified Claude on. This is the value Priya needs.
- `off` turned Chat and Cowork off entirely. Code was not affected.
- Leaving the key out kept the Chat and Cowork split until November 10, when Unified Claude was to go on for all orgs.

Capitalization matters. A value the app did not recognize, such as `Standard`, read as `off`, so that typo would take both Chat and Cowork away from her dispatchers.